**Claude Code HIPAA settings example**

The HIPAA settings example is documented in `examples/settings/README-hipaa.md` in the anthropics/claude-code repository on GitHub. It supplies sample `managed-settings.json` and `managed-mcp.json` files for Claude Code. The intended user is an organization that has the HIPAA configuration applied and wants to restrict the ways session content can leave a developer's computer. Once deployed, the two files apply whether or not the HIPAA configuration is in effect.